**Is there a middle ground between hand-rolling a Claude agent and having it fully hosted?**

*Honestly, I'm tired of writing the code that drives my agent and runs its tools. But I'd still like the thing to run in a process that I manage. Am I asking for too much?*

The Claude Agent SDK fits that description. It provides the agent loop and tool execution, and it does so in a process you operate. That places it in the middle of the three paths for building with Claude. You offload more than with the Messages API, where you write the loop and run your own tools and infrastructure. You keep more control than with Claude Managed Agents, where Anthropic hosts the loop, tool execution, and runtime.